**Updating a skill for a team on AWS**

Elena's insurance-software team reaches Claude through Claude Platform on AWS. A colleague handed her an upload command that points at `api.anthropic.com`, and she needs the equivalent for her setup to publish revised skill files.

The beta Create Skill Version method has its own form on Claude Platform on AWS. The host contains the AWS region, the Bearer token is the `ANTHROPIC_AWS_API_KEY` value, and the workspace is named in an `anthropic-workspace-id` header:

```bash
curl https://aws-external-anthropic.$AWS_REGION.api.aws/v1/skills/$SKILL_ID/versions \
    -H 'Content-Type: multipart/form-data' \
    -H 'anthropic-version: 2026-10-21' \
    -H "Authorization: Bearer $ANTHROPIC_AWS_API_KEY" \
    -H "anthropic-workspace-id: $ANTHROPIC_AWS_WORKSPACE_ID" \
    -F 'files[]=@/path/to/file'
```

Elena sets the four variables: region, skill ID, key and workspace ID. The body is the same as on the direct Claude API, namely multipart form-data with the files in `files[]`. All files must share one top-level directory that has SKILL.md at its root.